Before Cowork downloaded the files it needs in order to run, Claude Desktop v1.11187.4 (2026-06-05) began alerting users who were short on storage with a low-disk-space warning. Users of local Cowork projects also gained a way to set effort and thinking while a session was under way, through the in-session effort and thinking controls that shipped in that version.